A backend developer at a logistics startup scripts everything in raw curl with one shared set of headers. His agent and session calls succeed, but the call that creates cross-run storage for the agent is rejected over a header.

According to the CMA API reference in Anthropic's launch-your-agent skill, the Claude Managed Agents docs' examples now send a different beta header on `/v1/memory_stores` calls:

```
anthropic-beta: agent-memory-2026-07-22
```

It goes in place of `managed-agents-2026-04-01`. Sending both values on one call returns a 400, so the reference says to replace the value for the rejected call and never append it. The SDKs and the `ant` CLI make the swap automatically, which leaves it as a concern for raw HTTP requests. Attaching a memory store is a session call, so that request keeps `managed-agents-2026-04-01`.